A file path with a short preview, in the spot where a full result might be expected, is normal in transcripts that the Claude Compliance API returns for local sessions (Claude Enterprise sessions on users' machines). So is a call `input` that only points to a file. Both occur when the text of a connector call or its saved result lives in a file, because connector text kept in a file isn't returned with the connector call.